**When a drafted AI policy feels too restrictive**

Sometimes a nonprofit reviews the AI usage policy that Claude wrote and finds that its default structure reads as too restrictive. The order in the draft is not fixed. According to Claude Academy's "Generate an AI policy" use case, which also advises leading with what staff can do with AI tools before covering limits, the remedy is to stay in the conversation and ask Claude to reorder the sections.